# Review comments on an invoice extraction plan for Claude Fable 5.2 in a CMEK organization

The proposal under review extracts invoice fields as JSON with `claude-fable-5-2` through the Messages API. The organization uses customer-managed encryption keys (CMEK). The author suggested four ways to guarantee well-formed results.

**1. "Set `output_config.format`, or mark the tool `strict: true`."**
Both are forms of structured outputs: the first is JSON outputs and the second is strict tool use. With CMEK, structured outputs aren't available for Claude Fable 5.2 or Claude Mythos 5.2, the same as for Claude Fable 5.1. Take both fields out of the requests and validate the output in application code.

**2. "Force the extraction tool with `{type: "tool", name: "..."}`."**
Forced tool calls return a 400 error on Claude Fable 5.2 and Claude Mythos 5.2, and `{type: "any"}` fails the same way. This rule carries over from Claude Fable 5.1 and applies with or without CMEK. The accepted tool choice values are `{type: "auto"}`, which is the default, and `{type: "none"}`.

**3. "Start the assistant message with an opening brace."**
Writing the beginning of the model's reply is called prefill. Claude Fable 5.2 and Claude Mythos 5.2 reject it with a 400 error, as Claude Fable 5.1 does. Describe the required format in the system prompt.

**4. "Tune `temperature` for consistency."**
Leave out `temperature`, `top_p`, and `top_k`, as on Claude Fable 5.1. Some values of these sampling parameters produce a 400 error.

**Requested changes.** State the invoice fields and JSON layout in the system prompt, leave tool choice at `{type: "auto"}`, send no sampling parameters, and add a validation step that checks each response before it is stored.